A Developer API key succeeds against Claude Opus 5.6 or Claude Fable 5.2, yet the same organization's App Attest app on iOS or macOS gets a 400 error from them. Both are Covered Models, which require 30-day data retention. The fix is to enable 30-day retention for the workspace the app belongs to, bearing in mind that the workspace's Developer API key requests then fall under the setting as well. This pattern occurs in organizations that have Legacy ZDR (legacy zero data retention).